**Q: I assumed every Claude SDK ships the tool runner, but I can't find it in Rust. What am I missing?**

Nothing, because the Rust SDK doesn't include one. The tool runner is a beta helper that executes tools when Claude calls them, handles the request/response cycle and tracks conversation state. It's available in the Python, TypeScript, C#, Go, Java, PHP and Ruby SDKs.

A Rust application uses the manual tool-use loop. That means your own code takes on the jobs the runner would otherwise do: handling Claude's tool calls, sending back the tool results, and managing the conversation.